A platform engineer at an online furniture retailer wants Claude Code to run through Amazon Bedrock, which her company already uses. On first launch she sees a login prompt and doesn't know how to point the tool at her cloud account.

Claude Code supports three cloud providers: Amazon Bedrock, Google Cloud's Agent Platform, and Microsoft Foundry. For any of them, she sets the provider's required environment variables before running `claude`.

She also has a guided route. Selecting **3rd-party platform** at the login prompt launches an interactive setup wizard, which covers Bedrock and Agent Platform. Since she is on Bedrock, either approach works for her. A colleague at a sister company on Microsoft Foundry would set the required environment variables first and then run `claude`.